**A flagged command in the Manual mode review**

The Manual mode review is the inference provider's check of Claude's shell commands in the Claude tab of Claude Desktop 19.39161.1 or later, including deployments on Amazon Bedrock Mantle. If the review flags a command, the command doesn't run, and Claude doesn't ask the user. A command that gets no verdict is handled differently: the `builtinToolPolicy` key decides.